Using Claude on AWS from Python can mean either of two offerings, and the install command depends on which one the application targets. An application built for Claude Platform on AWS installs the Anthropic Python SDK with `pip install "anthropic[aws]"`. One that goes through Amazon Bedrock uses `pip install "anthropic[bedrock]"` instead. The bracketed names, `aws` and `bedrock`, are distinct pip extras (optional add-ons) of the `anthropic` package.